Unused tax space, a Roth conversion window that is closing, the sequencing of RMD and IRMAA, and Social Security are among the issues a financial advisor may face in one household. Singling out the one action of highest value, with proof of why, is the aim of a deep single-household analysis available in Claude. It is delivered by next-best-action, a skill in the Zocks Advisor Intelligence plugin that needs the Zocks MCP connection.